SEP-1699, the Model Context Protocol proposal created on 2025-10-22, points out that an empty `data` string is explicitly permitted by the server-sent events (SSE) standard. According to that standard, a client receiving such an event records its `id` for use as `Last-Event-ID` and otherwise ignores the event. Ignoring it means the client does not call the event handler callback. SEP-1699 has Final status as a historical record, with the current MCP specification as the authority.